Capturing, sending, recording and displaying media in a Zoom meeting on Windows each have working example code. Raw video capture in YUV420 is shown with recording versus streaming and the permissions involved, and screen shares can be captured as YUV420 frames too. A virtual camera, mic or share sends custom video, audio or shared content. Local MP4 recording comes with its permission flow and encoder monitoring, and a Custom UI example arranges an active speaker plus gallery. These Zoom Windows Meeting SDK examples belong to zoom-meeting-sdk-windows, a skill in the partner-built Zoom plugin in anthropics/knowledge-work-plugins.